Only part of Claude's self-written notes enters a new Claude Code session at launch. The cutoff is 200 lines or 25KB, and the limit that is reached first ends the load. This loading happens only while auto memory (the notes Claude saves for itself between sessions) is turned on. Detailed material goes into separate topic files so that the loaded portion stays short. The file read under this cutoff is the auto memory index, `MEMORY.md`.